Qonto MCP connects a user's Qonto business account to Claude through the Qonto plugin in the Claude marketplace. Its card tools include the following four:

```
create_card
change_card_status
get_card_iframe_url
create_card_request
```

The same listing says that, once Qonto MCP is connected, Claude can manage debit, virtual, and flash cards, and that every action runs with the access the user already has in the Qonto app.